**How does a Cloud KMS key get tied to one specific customer of ours in Enterprise Frontier Safeguards?**

Through an extra label. When your customer creates their own Google Cloud KMS key for Enterprise Frontier Safeguards (EFS) on Claude Platform, they follow Anthropic's Google Cloud KMS guide. At the step that adds the organization label, they add a second label named `anthropic-efs-user-profile`. Its value is their user profile ID converted to lowercase, so `uprof_011CZkZCu8hGbp5mYRQgUmz9` becomes:

```text
uprof_011czkzcu8hgbp5myrqgumz9
```

The new label goes alongside the organization label and doesn't replace it. After that, the customer sends you the key's full resource name so that you can register the key with Anthropic. Lowercasing is specific to Google Cloud KMS; the equivalent Azure Key Vault tag keeps its capitals.